# Making Claude Approvals non-blocking versus turning it off

Claude Approvals reports, through a check on each covered GitHub pull request, who still has to approve. A team that finds the check in its way has two different remedies, and they differ in what keeps running.

The first remedy keeps Approvals on. The team begins by no longer requiring the check on branches other than the default branch. It then sets `mode: observe` in every policy file in the repository, so that the check shows what the policy would decide. Where an organization policy exists, the repository has to be excluded from it as well: in the config repository that holds the policy, every organization rule gets `"!org:<repository>/**"` added to its `paths`. The check then normally stops blocking merges. Spending continues, because classifiers, such as `claude/code_review`, still run and are billed.

The second remedy turns Approvals off, at the level of one repository, a GitHub organization, or the entire Claude organization. For a GitHub organization, a person with an Owner role or the Claude Ship Admin permission opens **Organization settings > Claude Ship** (claude.ai/admin-settings/claude-ship), clicks **Edit** on the organization's row, and turns off **Claude Approvals**. The same method serves a single repository when its **Edit** dialog shows **Claude Approvals**. The switch is the third of four steps: stale approval dismissal and removal of the required check come before it, and dismissing Claude's reviews comes after.

Turning off Code Review alone doesn't reliably end billed reviews, since a policy can start them where Code Review is off. When both features are going away, Approvals is turned off first.